# Troubleshooting External Storage and CMEK keys with Compliance API activities

The Compliance API feed, `GET /v1/compliance/activities`, helps explain the state of External Storage (a bucket your organization owns and registered) and of CMEK (customer-managed encryption key) external key configs.

**New data stopped arriving in our bucket.**
Filter for `org_external_storage_draining`. This activity appears when a workspace update or archive detached the storage and no workspace was left using it. After the detach takes effect, the bucket receives no new data. What it already holds is kept until it expires.

**We registered a bucket and want to know whether it was activated.**
Find `org_external_storage_activated` for that storage. It records that the organization activated the External Storage once verification had passed. The `org_external_storage_created` activity covers registration only.

**We cannot tell which storage an activity refers to.**
Match on `external_storage_id`. This tagged ID string is present in all five External Storage types: `org_external_storage_created`, `org_external_storage_activated`, `org_external_storage_updated`, `org_external_storage_draining` and `org_external_storage_deleted`.

**Our script counted a key as working because a "validated" activity exists.**
The type `org_external_key_validated` says only that the config was checked against the customer's key management service (KMS). The outcome of the encrypt/decrypt roundtrip is in `validation_result`, which can be `"failure"` or `"unspecified"` as well as `"success"`. Test that field:

```python
passed = (
    activity.get("type") == "org_external_key_validated"
    and activity["validation_result"] == "success"
)
```

**An expected activity is not in the response.**
Check `has_more`. A short page does not mark the end of the feed, and paging should continue until `has_more` is `false`.